An empty summary block in a Claude API beta Messages response needs no cleanup: returning it exactly as received is allowed, and the server ignores it. Null summary text means that no summary was produced, and it occurs only on blocks that lack a `signature`. Signed blocks, which come with the compact-2026-09-04 beta, always have non-null text. The field in question is `content` on the `compaction` block.